An online shop generates product descriptions in bulk with Claude. To avoid sending too much too fast, its developer counts calls in a local variable and guesses how many are left. The guess drifts whenever another process is also making requests.

The Claude API reports rate limit information in its response headers. Their names follow the pattern `anthropic-ratelimit-*`, and `anthropic-ratelimit-requests-remaining` is one of them. In the C# SDK they are reached by putting `WithRawResponse` after the client, which returns the HTTP response.

```csharp
using var response = await client.WithRawResponse.Messages.Create(new MessageCreateParams
{
    Model = "claude-opus-5-6",
    MaxTokens = 1024,
    Messages = [new UserMessageParam { Content = "Describe a ceramic mug." }],
});

if (response.TryGetHeaderValues("anthropic-ratelimit-requests-remaining", out var values))
{
    Console.WriteLine(string.Join(", ", values));
}
```

The shop's job can pace itself on the reported value rather than its own counter.